A communications manager wrote a cost-saving tips document for staff who use Claude, posted it on the intranet, and suspects hardly anyone has opened it. Claude Enterprise organization instructions suit this job better, because they reach members inside the conversation, at the moment cost is incurred, and nobody has to go find a document. Instructions that can help with consumption include these:

- Keep answers to the short version unless the member asks for more.
- Work from the files the task needs rather than everything attached.
- Reserve the highest effort for work that needs it.

She should understand what this does and does not do. Organization instructions are soft steering that can shape Claude's output; they are not a hard limit. Ceilings on spending come from spend caps.